A university press is building an internal form where managers pick a team for a new colleague in the company's Claude organization. The dropdown is hardcoded, and it misses the teams that come from the corporate login system.

The Claude Enterprise Admin API can fill the dropdown. `GET /v1/organizations/rbac_groups` returns the enterprise's groups, including the `scim` groups that an identity provider manages. It requires an Enterprise Admin API key with the `read:rbac_groups` scope. In the Python SDK, the method sits under the beta namespace, so the path begins with `client.beta`:

```python
client = anthropic.Anthropic()

groups = client.beta.organization.rbac_groups.list(limit=20)

for group in groups:
    print(f"{group.id}: {group.name} ({group.source_type})")
```

Since `scim` groups can be read but not modified, the form can use `source_type` to mark them as view-only. Group endpoints exist only for Claude Enterprise, not for Claude Console organizations.